**Reading `Stop hook failed` and `Stop hook reported a problem`**

Seeing `Stop hook failed` in the Claude Code terminal, with a line of stderr, points to a background hook that ended with a non-zero code other than 2. The wording `Stop hook reported a problem` points to exit code 2 from a hook not using `asyncRewake`; in that case events like `PreToolUse`, `PostToolUse`, and `Stop` forward the stderr to Claude as well. Such notices appear on the next turn after an async hook, a command hook with `"async": true`, exits non-zero.